**Q: When the writer agent revises its work in an Outcomes loop, does the grader remember its earlier verdict and only look at the parts it flagged?**

It doesn't. The Outcomes grader in Claude Managed Agents (beta) is stateless: on every iteration a fresh grader re-checks the whole artifact against your rubric, the written definition of "done." Items that passed earlier get examined again along with the ones that failed.

A Claude Cookbook run published May 3, 2026 showed this across three grading passes on a research brief. The second pass rejected the brief over a single item, a press-release exhibit cited where a 10-K or 10-Q was required. The third pass reported on all 7 coverage items and all 6 citations again before returning `satisfied`.